During a big scripted job in Claude Code, such as a codebase-wide audit spread over many subagents, two measures show progress: the phase the run has reached and the count of agents that are done. Jobs of this kind are called dynamic workflows. Both measures, for runs in progress and for completed ones, come from typing `/workflows`.